**Q: I installed the Brand Voice plugin but haven't hooked up any of our tools yet. What will discovery tell me if I run it anyway?**

With no platforms connected, the `/brand-voice:discover-brand` command in Tribe AI's Brand Voice plugin for Claude Cowork tells Claude to explain what you can connect. There are two groups. The plugin supports MCP servers, its connections to outside tools, for Notion, Atlassian Confluence, Box, Figma, Gong, Granola and Microsoft 365. Google Drive and Slack fall in the second group: the command has Claude describe them as available through native Claude integrations.